While preparing a pub quiz round called "This Month in the News," a host asks Claude Opus 4.8 for questions and answers. Two of the answers disagree with the headlines he remembers, and he wonders whether he worded the request badly.

The wording is probably not the cause. Every Claude model has a knowledge cutoff, meaning the date where its training data ends, and Claude Opus 4.8 was trained on data up until January 2026. When someone asks a Claude model about events more recent than its cutoff, the model may not have accurate information. A round about news from after January 2026 falls into that gap for Claude Opus 4.8. The host should check each answer about later events against a current news report before reading it out. A model with a later cutoff, such as Claude Opus 5.5 (June 2026), carries the same warning past its own date.